"iubenda: Privacy policy & cookie banner" is a plugin listed in the Claude marketplace on claude.com. Its stated subject is compliance with the GDPR (General Data Protection Regulation) and the CCPA (California Consumer Privacy Act), and its tagline names three areas: cookie consent, a cookie scanner, and terms and conditions. The listing presents the plugin as a way to handle a website's privacy compliance by asking Claude.